The `tools` array inside each request's `params` on the Claude API's beta Create a Message Batch endpoint (`POST /v1/messages/batches`) defines the tools that the model may use for that request. A client tool, which the developer's own code runs, is defined by a `name`, an optional but strongly recommended `description`, and an `input_schema`, the JSON schema for the input the model produces. Server tools each have their own behavior. This definition offers a stock price lookup:

```json
[
  {
    "name": "get_stock_price",
    "description": "Get the current stock price for a given ticker symbol.",
    "input_schema": {
      "type": "object",
      "properties": {
        "ticker": {
          "type": "string",
          "description": "The stock ticker symbol, e.g. AAPL for Apple Inc."
        }
      },
      "required": ["ticker"]
    }
  }
]
```